**`scroll_amount` and `scroll_direction`**

`scroll_amount` is a count of scroll-wheel clicks, and `scroll_direction` is one of `"up"`, `"down"`, `"left"` or `"right"`. Both belong to the `scroll` action of `computer_toolset_20260801`, the Claude API computer use toolset.

```json
{ "name": "scroll", "toolset_name": "computer", "input": { "coordinate": [500, 400], "scroll_direction": "down", "scroll_amount": 3 } }
```

Scrollbars, dropdowns and similar elements might be tricky for Claude models such as Claude Opus 5.5 to manipulate with mouse movements. If that occurs, try prompting the model to use keyboard shortcuts.